After giving the main agent a shipment lookup tool, a developer at a courier firm fears it will answer from that one tool, or grab the wrong skill entirely.

The break map in Anthropic's single-agent-loop-kit names both risks. A "shortcut" follows a fold (a subagent turned into a skill and tools) or a merge: the main agent answers from a tool it now holds, where a specialist used to gather more. A plain task in each neighbouring domain catches it, graded on a fact only the full lookup supplies, with two reps or more, since it tends to show in one. A "wrong pick" follows a fold or an as-tool change, where a subagent is called as a tool: the agent reaches for the wrong skill or tool, or none. One plain task per domain, plus a few asks loose enough to belong to two, catches it, graded on the outcome.